Claude Cowork is an agentic way of working with Claude, meaning that Claude plans and carries out the steps of a task instead of only replying in a conversation. Cowork can run on the user's computer. From there it completes work across three kinds of resources: the user's files, the user's browser and the user's tools. This reach is what separates it from Claude Chat, the conversational mode on web, desktop and mobile.